Marta maintains a script that registers company buckets with Anthropic, and teammates keep feeding it values such as `s3://Team_Data` or `gs://google-exports`. She wants to reject bad names before any request goes out.

Her script calls Create External Storage in the Claude API (`POST /v1/organizations/external_storage`, beta, header `anthropic-beta: efs-2026-10-01`). The `bucket_name` inside `provider_config` follows these rules:

- It is the bare name, without `s3://` or `gs://`.
- It has 3 to 63 characters, all lower-case letters, digits or hyphens.
- It starts and ends with a letter or digit.
- For a Google Cloud Storage bucket (`type: "gcp"`), it also can't start with `goog` or contain `google`.

Under these rules `team-data-01` is acceptable for either provider. `s3://Team_Data` fails for its prefix, its capitals and its underscore. `google-exports` is invalid for Google Cloud Storage even once the `gs://` prefix is removed, and `-logs` fails for its leading hyphen.